**Q: I heard Cox Communications got something like seven times its money back on AI. Is that figure right, and over what period?**

That matches what was reported. The Claude case study on Cox Communications, dated June 29, 2026, said Cox achieved a 7x return on its first year of AI investment. It listed three marketing results alongside that number: 55% faster speed to market, 40% higher campaign efficiency, and a 2-point lift in business-to-business (B2B) marketing conversion. The conversion figure carries a qualifier, since the case study described it as an early indication. Cox reached these results with Claude while working with Accenture to rebuild its B2B marketing and sales.